`RUNBOOK.md`, the Cobrowse 5-Minute Preflight Runbook in the Zoom plugin's `cobrowse-sdk` skill, describes its own status plainly: it is an operational convention that is recommended, and it is not a required skill file. It points out that the standard entrypoint for an agent skill is `SKILL.md`, and adds that `SKILL.md` also serves as a navigation convention for larger skill docs.